Lena is sketching a pie chart for a magazine archive tool. Each article would be sliced by topic, and she assumes that the topic numbers from Claude will total one whole. The sample output for classification with Claude's tool use shows otherwise.

In the Claude Cookbook's JSON extraction recipe (April 3, 2024), Python code sent `claude-haiku-5-5` the sentence "The new quantum computing breakthrough could revolutionize the tech industry." along with a `print_classification` tool and five categories named in the prompt. The model scored all five:

```json
{
  "categories": [
    {"name": "Technology", "score": 0.95},
    {"name": "Business", "score": 0.3},
    {"name": "Politics", "score": 0.02},
    {"name": "Sports", "score": 0.01},
    {"name": "Entertainment", "score": 0.02}
  ]
}
```

These values do not add up to 1.0. The tool describes each `score` only as ranging from 0.0 to 1.0, so Lena should not plot the raw numbers as shares of a pie.